Update Bundle Repositories, the beta Claude API endpoint that replaces a Claude Tag Bundle's GitHub repository lists, can be called with curl. This example uses `anthropic-version: 2026-10-21`, the beta header value `experimental-claude-tag-2026-10-21`, and a bearer token taken from `$ANTHROPIC_API_KEY`. It gives Claude read-only access to `acme/docs` and write access to `acme/api` and `acme-labs/*`.

```bash
curl https://api.anthropic.com/v1/organizations/claude_tag/bundles/$BUNDLE_ID/repositories \
    -H 'Content-Type: application/json' \
    -H 'anthropic-version: 2026-10-21' \
    -H 'anthropic-beta: experimental-claude-tag-2026-10-21' \
    -H "Authorization: Bearer $ANTHROPIC_API_KEY" \
    -d '{
          "read_only_repositories": [
            "acme/docs"
          ],
          "repositories": [
            "acme/api",
            "acme-labs/*"
          ]
        }'
```